Two product lines at a construction-bidding software company, one for estimates and one for permits, run in separate Anthropic organizations with no connection between them in the Verification Portal. Both will offer clients a no-retention option, and an engineer suggests joining the organizations to save a signature.

Either route works for offering zero data retention (ZDR) to end customers, but the decision comes first, because a company can't undo an organization link itself.

* **Keep them separate:** an admin accepts the terms in each organization.
* **Link them:** check for reasons to wait, link the organizations at https://portal.anthropic.com/linked-accounts, and accept once.

If there is a chance that the permits product should stay apart, accepting twice preserves that separation. Linking saves one acceptance and can't be reversed by the company on its own.